**I'm new to MCP and keep seeing SEP-1319 mentioned. Does it make the protocol behave differently, or is it something else?**

It's something else. SEP-1319, a Model Context Protocol proposal created on 2025-08-08, refactors the specification document itself and leaves protocol behavior alone. Payloads that used to be written inline inside an RPC method definition become standalone named schemas. For `tools/call`, the TypeScript definitions end up like this:

```ts
export interface CallToolRequestParams extends RequestParams {
  name: string;
  arguments?: { [key: string]: unknown };
}

export interface CallToolRequest extends Request {
  method: "tools/call";
  params: CallToolRequestParams;
}
```

Before the refactoring, `name` and `arguments` sat directly inside `params` in `CallToolRequest`. The data is the same and only its place in the document moved. The SEP is Final and preserved as a historical record, so the current MCP specification governs actual requirements.